**Who keeps an MCP Working Group on track**

Organizing a Model Context Protocol (MCP) Working Group so that it lives up to its expectations falls to two kinds of people. The person who informally guides the group or acts as its voice is called a Facilitator. The person who officially represents the MCP steering group is called a Maintainer, and a group may operate without one. SEP-1302, dated 2025-08-05, describes both roles; it has Final status and records the design as accepted, without subsequent changes.